**Q: I figured the rebalance review in Claude for Financial Advisors would draft trades for any drift from target, however small. Isn't that the whole point of it?**

No. Step 4 (Rebalance Prep) of the `portfolio-rebalance-review` skill does identify tax-aware adjustments that would bring the household back to target, but it carries the instruction "Don't rebalance for rebalancing's sake". Drift within the allocation bands is fine, and the tax costs of trading can exceed the benefit. Where the call is close, Claude is told to show the breakeven. The skill also has Claude check pending cash flows, meaning contributions, withdrawals and RMDs (required minimum distributions), before any sell appears in the plan.